An operations team is building a release bot on Claude Managed Agents. Their rule is strict: when the bot asks an engineer to approve a production change, everything halts until the engineer answers, with no other steps taken in the meantime.

Async tools, which let an agent keep working and answer messages while tool calls run, are a good default for new Managed Agents sessions and deployments. This bot is an exception. With async tools on, an approval holds only its own call and not the agent, so the bot could continue with other work while the engineer thinks.

When all work must stop while a person decides, leave async tools off. The team simply omits `async_tools` when creating the session, which means `{"type": "disabled"}`. The agent then does nothing else until its tool calls have results.